**Finding which Claude Tag channel setting changed**

To learn which setting changed on a Slack channel or workspace in Claude Tag, translate the Activity Feed's names back to setting names. Turning `enabled` on or off shows up as `slackbot_version`, edited `instructions` as `system_prompt_addendum`, a new `model` as `default_model`, and a new `environment_id` as `default_environment_id`. The `guest_policy` setting keeps its name, and any `reply_mode` change produces the pair `self_sleep` and `wake_level`. These names appear in `updated_fields` of the `ccr_agent_updated` event. The Claude Tag API is a beta limited to Claude Enterprise, and recording requires the Compliance API to be on.